Some external entries in a plugin marketplace are left without a pinned commit SHA on purpose, and a nightly SHA refresh would otherwise pin them again. To keep such plugins unpinned, a workflow passes their names to the refresh action so that it skips them, using the same list it gives to `validate-plugins`. In the `bump-plugin-shas` action from anthropics/claude-plugins-community, the input for this is `sha-exempt`.